**How the API recognizes a conversation that fell back**

To send a later request directly to a fallback model, the Claude API keeps the model's ID and a hash of how the conversation starts, without keeping the content. Two setups record nothing: customer-managed encryption keys and zero data retention (ZDR). Requests under either one don't get the direct route on later turns. That route is the part of the server-side fallback beta known as sticky routing.